**Q: What do I need to pip install to put OAuth in front of a Python MCP server?**

For the OAuth-protected Python example server in the Model Context Protocol (MCP) authorization guide, you need three packages: the MCP Python SDK, the HTTP client HTTPX2, and PyJWT.

```bash
pip install "mcp>=2.2" "httpx2>=2.5" "pyjwt[crypto]>=2.14"
```

Don't drop the `[crypto]` part. The example accepts JWT access tokens signed with RS256, and PyJWT needs its `crypto` extra for that algorithm. In the server, `httpx2` fetches the authorization server's metadata at startup and PyJWT verifies each token. The `mcp>=2.2` floor matters too: the example turns on the `validate_token_resource` setting, which requires version 2.2 and is ignored by earlier versions.